Each morning a wine retailer's audit report claims that three of the networks permitted to reach Claude differ from the company's spreadsheet, though nobody has touched either. The cause is normalization: the Admin API's IP allowlist endpoints (beta, header `anthropic-beta: admin-ip-allowlist-2026-10-22`) store each range in a standard form.

| Sent | Stored |
| --- | --- |
| `203.0.113.5/24` | `203.0.113.0/24` |
| `203.0.113.5` | `203.0.113.5/32` |
| `2001:DB8:0:0::/48` | `2001:db8::/48` |

A text comparison against the spreadsheet's spellings therefore reports differences that aren't real. The report should convert its own copy to the stored form before comparing.

The cleanup matters for writes as well. If a request carries two entries that are the same network, it is refused with 400 `ip_allowlist_duplicate_range`. The error gives that network in `ip_range`, and the retailer keeps a single entry for it and sends the list again.